**"Turned off" messages traced to one variable**

Kofi inherited a project from another contractor. When he tries to have Claude Code open a pull request, he gets a message beginning `Nothing started. Claude Code's built-in /ship is turned off while`.

That message names a variable to unset, such as `CLAUDE_CODE_DISABLE_SHIP`. This variable, which requires Claude Code v2.1.331 or later, turns off `/ship` (opens a pull request) and `/steward` (has Claude follow up on one that's already open). It can be set in the shell or under `env` in a settings file, so Kofi checks both places.

A different wording, `/ship is turned off right now`, has the same variable as one possible cause, when it was set after the session started. In both cases Kofi unsets the variable, quits, starts `claude` again, and reruns the command.